**Q: So we've got this job where an agent has to go through a big pile of reports, pull out the numbers, and reconcile them. Is there something in Claude Managed Agents built for work that splits into lots of parts like that?**

Look at dynamic workflows. They target tasks made of many pieces, such as reviewing hundreds of documents or cross-checking many sources. The agent writes a workflow, which is a program that runs many agents in phases and merges what they return. Because those agents can work simultaneously, a long job can be done sooner than if one agent handled every report in order.

You control the feature through the `workflows` setting of a `multiagent` block whose type is `multiagent_20261001`. Managed Agents is in beta, and that type isn't offered on Amazon Bedrock.